An independent gym owner receives a polished AI summary of fitness industry trends. It sounds confident, and he is about to accept it, though most of it seems to concern large chains. Claude Academy's AI Fluency for Small Businesses course calls the missing step Discernment, which means judging what came back and feeding that judgment forward. He evaluates the output critically on three counts: its quality, its relevance and any bias. He also evaluates the collaboration itself, meaning how the exchange between him and the AI is going. The judgment has a purpose, which is making the next prompt sharper. Having noticed the tilt toward chains, he writes a follow-up that asks about single-location gyms like his own.